**Prefix check: the three inputs that must stay fixed**

The Claude API's prefix check passes a thinking block only while all content before that block is unchanged. That content has three parts: the system prompt, the tool list, and every earlier message. An application using Claude Fable 5.1 therefore appends each assistant turn exactly as the API returned it, thinking blocks included, and leaves previous turns unedited between requests. With the Python SDK, the whole `content` value goes back:

```python
messages.append({"role": "assistant", "content": response.content})
```